`limit` is an optional numeric query parameter of the Claude API's List RBAC Group Members endpoint, which is in beta and open to Claude Enterprise organizations only. It sets how many items are returned per page. When it is omitted, the default is 20. The accepted range runs from a minimum of 1 to a maximum of 1000.

```
GET /v1/organizations/rbac_groups/{rbac_group_id}/members?limit=100
```

This request asks for pages of 100 members.